Felix is an Admin in his company's Claude organization and has been asked to stop Claude from using files with a certain Microsoft Purview tag. He can't manage the setting, so he wonders whether a custom role with the Privacy permission would fix it.

It wouldn't. The feature he needs is sensitivity label blocking, in beta for Enterprise plans, where the organization picks Purview sensitivity labels that Claude won't work with. Managing those labels takes one of these in Claude, on an Enterprise plan:

- Owner
- Primary Owner
- a custom role with Owner access

The Admin role can't manage labels, and neither can a custom role that has only the Privacy permission. Felix should hand the task to an Owner or Primary Owner, who finds "Blocked sensitivity labels" under Organization settings > Data and privacy.